A marketing associate at an advisory firm has written a quarterly client letter and wants a first check on the wording before passing it along. She also has a second letter that she hasn't started.

The `/compliance` skill in Anthropic's Claude for Financial Advisors plugin handles both. It pre-checks client-facing material against four areas: the SEC Marketing Rule, antifraud, books-and-records and Reg BI. For the finished letter it produces a findings table, suggested disclosures and a clean redraft.

For the unwritten letter she can ask for a draft. The skill writes it to the standard of its checklist and then reviews it the same way it reviews existing material. The result is a pre-check: Anthropic describes the plugin as educational and operational support for advisors, not investment, legal or tax advice.